**Q: I'm new to this. The Claude Cookbook's scheduled repository reviewer has a `MODEL` setting. Am I allowed to change it, and why is it fixed to one value in the first place?**

You can change it. `MODEL` holds the alias of the Claude model that the reviewer runs on, and swapping that alias is how you trade cost against capability in this Claude Agent SDK (Python) recipe. The value is pinned so that a model change is deliberate, something you decide to do. It is one of four things the recipe lets you customize; the others are the prompts, the reply schema, and the turn and budget bounds.